Kenji maintains a ticketing API for a support team. Some of Claude's calls reach it without any token, so he combs through the list of permitted sites for an overlapping item. Nothing there matches his host, not even a wildcard.

In Claude Tag, an allowed domain entry is one cause of tokenless requests, since it attaches no credential, but there is another. A request also goes out with no token when the federated connection, the gateway link set up through federated agent access, doesn't cover it and the channel's environment allows the host. Since no domain entry covers the host, Kenji checks the connection's **Allowed hosts**, **Methods**, and **Path prefixes** against the failing requests, looking for a host, HTTP method, or path that the connection leaves out. Changing the connection needs an organization Owner, or an admin with full Claude Tag management permission.